**First time wiring GitHub Actions to Claude with Workload Identity Federation (WIF). In what order do the pieces of the workflow file go?**

Grant `id-token: write` and `contents: read` under `permissions`, put the federation variables in the job's `env`, check out the code, save GitHub's OIDC identity token to the token file, and run your Python script last. `ANTHROPIC_WORKSPACE_ID` is required when the federation rule covers multiple workspaces.

```yaml
permissions:
  id-token: write
  contents: read

jobs:
  call-claude:
    runs-on: ubuntu-latest
    env:
      ANTHROPIC_FEDERATION_RULE_ID: fdrl_...
      ANTHROPIC_ORGANIZATION_ID: 00000000-0000-0000-0000-000000000000
      ANTHROPIC_SERVICE_ACCOUNT_ID: svac_...
      ANTHROPIC_WORKSPACE_ID: wrkspc_...
      ANTHROPIC_IDENTITY_TOKEN_FILE: /tmp/gha-jwt
    steps:
      - uses: actions/checkout@v5
      - name: Fetch GitHub OIDC token
        run: |
          curl -sS -H "Authorization: Bearer $ACTIONS_ID_TOKEN_REQUEST_TOKEN" \
            "$ACTIONS_ID_TOKEN_REQUEST_URL&audience=https://api.anthropic.com" \
            | jq -r .value > "$ANTHROPIC_IDENTITY_TOKEN_FILE"
      - name: Run your script
        run: |
          pip install anthropic
          python your_script.py
```

The fetch step has to precede the script, because the Anthropic SDK reads that file.